**I'm about to switch inference to `gateway` on self-hosted Claude Managed Agents. Risk detection has been running fine. Will it carry on?**

No. An `inference.provider` of `gateway` is one of the server setups that stop risk detection checks.

What the page shows depends on your history. Because an earlier check completed on your server, expect **Failed**, and the label's tooltip can say that the server's setup stopped the check. A server with no completed check shows "Last check couldn't start" instead.

Neither message spells out the cause, so read the reason in the server log. `gateway` is only one example of a blocking setup, which makes it worthwhile to review risk detection's availability details before you change the provider.